**Managed Agents path in commerce-agents: gateway requirements**

The Managed Agents path in Anthropic's commerce-agents repository can run through an in-house gateway set in `ANTHROPIC_API_URL`, provided the gateway proxies the right endpoints. It must pass `/v1/skills` (multipart) and `/v1/agents`. For the host application it must also pass `/v1/environments`, `/v1/sessions` and the session event stream. The `anthropic-beta` headers have to arrive intact. A gateway that fronts only `/v1/messages` does not serve this path.